A build engineer looking at a slow pipeline's steps sees idle stretches between them, while several tasks also ran side by side. He asks which pauses really held things up.

In a zoom of the time chart from Anthropic's claude-tag-oncall plugin, gaps are measured along the main chain only: from a step's end to the start of the next step under the same parent. Parallel steps are drawn as rows in the zoom's waterfall of steps but never produce a gap.

A gap is labelled when it is the largest in the zoomed range or at least 5% of it. A problem gap is drawn as a hatched span in the problem hue, never a solid bar, so a wait never looks like work. The caption states the zoomed range and names the largest main-chain gap together with what the subject was waiting on during it.